**Q: An update event for our Claude Code agent proxy profile shows `access_mode: "all"`. Can we set our other profiles to "all" too?**

No. The value "all" is a legacy one for policies created before per-repository grants were required, and it can no longer be assigned. In the Compliance API's `ccr_agent_proxy_profile_updated` activity (from `GET /v1/compliance/activities`), each `github_access_changes` entry has an `access_mode` that describes how repository access is granted after the change. It is "none" for no access, "list" when access is restricted to an explicit repository list, or the legacy "all". To see whether the mode itself changed, check `previous_access_mode`. That field gives the mode before the change and is present only when the access mode changed.